Models with a 30-day data retention requirement need a specific storage choice when they serve customers ineligible for Enterprise Frontier Safeguards (EFS) on Claude Platform. Those customers get their own workspace, set up before their traffic starts, where EFS stays off and Human Review, the Anthropic team's look at what safety monitoring finds, stays on. For such models, that workspace has to use storage that Anthropic runs, which the Claude Console labels **Anthropic managed**.